Folder limits do the protecting when staff get read access to an Enterprise Frontier Safeguards (EFS) bucket. The KMS key they need for transcripts and review files also encrypts retained data, so their S3 grants must stop at `transcripts/` and the review folders (`review-cases/`, `review-responses/`, `review-summaries/`, `review-notices/`). In their own IAM policies, allow `kms:Decrypt` on the key, `s3:GetObject` under those folders, and `s3:ListBucket` with an `s3:prefix` condition. Reading earlier versions additionally takes `s3:GetObjectVersion` and `s3:ListBucketVersions`, limited in the same way.